A scanned report of 180 pages is too long for a single Claude API request to a model with a 200k-token context window, since those models take at most 100 images or PDF pages. Other models allow as many as 600, so the page count fits there. Large files can still be stopped by something other than page count or tokens, namely the request size limits, which might be reached before the token limit.